A freelance photographer has narrowed her search for a travel accessory to three products on Gadget Flow. Flipping between their pages, she keeps losing track of which costs less and which is in stock.

The `compare-gadgets` skill, part of the Gadget Flow plugin in the Claude marketplace, is built for this moment. It compares two to five Gadget Flow products side by side on price, availability, brand, site score and specifications. Her three candidates fall within that range, while a list of six would exceed it.

The plugin's listing says the skill is for use when someone asks to compare gadgets, asks "which is better", or asks "X vs Y". With the plugin added to Claude, she can name her three products and ask which is better.